**Q:** I assumed Claude Tag credentials were one org-wide collection, so I went looking for a top-level credentials path. Where do they actually live?

**A:** Credentials belong to a Bundle, and the URL reflects that. In the Claude Tag API (beta, Claude Enterprise organizations only), each credential endpoint begins with the Bundle's own address:

```
https://api.anthropic.com/v1/organizations/claude_tag/bundles/{bundle_id}
```

Put your Bundle's ID in place of `{bundle_id}`, then append `/credentials`, or `/credentials/{credential_id}` to address a single credential. Two things go with every one of these requests: an Enterprise Admin API key and the Claude Tag API headers. The beta header value for this API is `experimental-claude-tag-2026-10-21`.